**Can I pass a URL policy or file policy to the computer toolset class, like I do with the browser one?**

No, those belong to the browser class only. In Claude's Python and TypeScript SDKs, where both classes are in beta, the computer toolset takes three options: `configs`, `confirm` and `tool_configs` (`toolConfigs` in TypeScript).

The browser toolset takes the full set, and each option means the same thing in both languages:

| Python | TypeScript |
| --- | --- |
| `configs` | `configs` |
| `confirm` | `confirm` |
| `url_policy` | `urlPolicy` |
| `file_policy` | `filePolicy` |
| `tool_configs` | `toolConfigs` |
| `_browser_state` method | `browserState` |

The last row is the state report. Python supplies it through a method named `_browser_state`, while TypeScript uses `browserState`.